Shorter answers from this turn onward, with the cached history still being read: a Claude API application gets both by leaving its core prompt alone and putting the new rule at the end. Not one byte of top-level `system` changes from request to request.

```json
"system": [{"type": "text", "text": "<stable core>", "cache_control": {"type": "ephemeral"}}],
"messages": [
  ...history,
  {"role": "user", "content": "..."},
  {"role": "system", "content": "Terse mode enabled - keep responses under 40 words."}
]
```

The final entry is a mid-conversation system message. Models such as Claude Opus 4.8 and Claude Mythos 5.2 accept it on supporting platforms, whereas Claude Sonnet 5 does not.